**Q: I assumed Claude could only tell me that a meeting has no room and that I'd have to fix the invite myself. Is that right?**

No. Claude in Chrome, the extension that lets Claude click and type on web pages for you, can book rooms and add video links directly to calendar events. A practical sequence is to let it review tomorrow's meetings in Google Calendar, read its list of what needs fixing, and then approve the changes. Your approval can include preferences, such as a floor:

```
Yes, book those rooms and add the Meet link. Use a room on the 6th floor if available—that's where I sit.
```